The International Rescue Committee's Claude-built dashboard surfaced a gap that no one had seen across facilities before. From January through May 2026, more than 6,000 pregnant women attended prenatal checkups at IRC-supported facilities, while medical personnel attended only 1,762 births in the same areas. A field investigation showed how women in conflict-affected areas navigate pregnancy and childbirth, from traveling to relatives in safer locations to relying on trained community midwives when health centers close.